**Q: Is a thread ID enough to fetch thread events for Claude Managed Agents on Bedrock?**

You need two IDs, because the URL carries both. The List Session Thread Events endpoint on Amazon Bedrock (part of the beta Managed Agents API) has two path parameters, and each is a string:

- `session_id` uniquely identifies the session that owns the thread.
- `thread_id` names the thread whose events you want returned.

They slot into the path in that order:

```
GET /anthropic/v1/sessions/{session_id}/threads/{thread_id}/events
```

In practice, keep the session's ID stored next to each thread ID, since the request path is incomplete without it.